A jump in score for a Claude-powered genealogy research helper looked great until a second run with another seed failed to reproduce it. The developer wants that doubt to stay attached to the round. In the `/claude-api hillclimb` workflow, which tries one variant of an app after another against an eval, each variant's folder has a `summary.json` header for the report:

```json
{ "description": "Enable web_search tool",
  "target": "tools",
  "suspicious": "val lift not replicated on a second seed" }
```

`description` says what changed. `target` names what was touched and is one of `system_prompt`, `skill`, `tools` or `code`. `suspicious` notes a doubtful result. Every field is optional. Aggregate stats do not go in this file, since the report recomputes them from `results.jsonl`.